A paralegal supporting a securities practice has two questions about a public company: which warnings changed between this year's annual report and last year's, and what its insiders have been trading.

The `edgartools-sec-data` skill in anthropics/cwc-workshops gives a pattern for each, using the `edgartools` Python package. For a year-over-year risk-factor diff, it pulls Item 1A, the Risk Factors section, from this year's and last year's 10-K and compares them. The list of 10-K filings is sorted, so the first two entries are the ones to take. For insider activity, it lists Form 4 filings, which report insider transactions.

```python
from edgar import Company

company = Company("NVDA")
company.get_filings(form="10-K")   # sorted; take the first two
company.get_filings(form="4")      # Form 4 insider transaction filings
```

Each 10-K's risk text comes from `filing.obj()` indexed with `"Item 1A"`.